**Q: Curious what the model actually sees when I send `tools` to the Claude API. Does my own system prompt get dropped?**

Your system prompt is kept. Whenever a request includes `tools`, the API builds a special system prompt that directs the model to use those tools and supplies the context they need. It holds formatting instructions first, then tool definitions in JSON Schema, then your system prompt if any, and finally the tool configuration:

```text
In this environment you have access to a set of tools you can use to answer the user's question.
{{ FORMATTING INSTRUCTIONS }}
String and scalar parameters should be specified as is, while lists and objects should use JSON format. Note that spaces for string values are not stripped. The output is not expected to be valid XML and is parsed with regular expressions.
Here are the functions available in JSONSchema format:
{{ TOOL DEFINITIONS IN JSON SCHEMA }}
{{ USER SYSTEM PROMPT }}
{{ TOOL CONFIGURATION }}
```